A delta message is a new message, appended to a Claude API conversation, that states only what has changed about a session fact announced earlier. Naming both values makes the change clear:

```json
{"role": "system", "content": "Primary working directory: /repo/worktrees/x (was /repo)"}
```

The original announcement is left exactly as sent. This matters on preserved-thinking models such as Claude Fable 5.2, where `thinking` blocks are checked against every message before them and rewriting an earlier line invalidates the reasoning that follows it. On Claude Fable 5.2, a plain system message like this one needs no beta.